**Leftover worktrees after subagent and workflow runs in Claude Code**

If directories remain on disk after Claude Code subagents or workflow agents complete, and your `WorktreeCreate` hook built them, that is expected behavior. A subagent using `isolation: "worktree"`, or an agent that a workflow runs in its own worktree, keeps its hook-created working copy when it finishes. You have to remove these yourself after the work is complete, because the end of such an agent does not trigger your `WorktreeRemove` hook.